The ∷ mark is a prefix that Claude Code shows in the conversation. Since version 2.1.337, most warnings, errors and notices start with it, though not all of them. Its purpose is to make these messages easier to tell apart from Claude's replies. Claude Code is Anthropic's agentic coding tool.